**Q: I have one Zoom OAuth token that carries both the main MCP scopes and the Docs MCP scopes. I can paste it into both variables for the Zoom Plugin for Claude, can't I?**

You can. The partner-built Zoom Plugin in Anthropic's `knowledge-work-plugins` repository reads the main Zoom MCP server's bearer token from `ZOOM_MCP_ACCESS_TOKEN` and the Zoom Docs MCP server's token from `ZOOM_DOCS_MCP_ACCESS_TOKEN`. Those two variables can hold the same value on one condition: the single OAuth token must include both the main Zoom MCP scopes and the Zoom Docs MCP scopes. Your token meets that condition. After setting the variables, restart Claude Code or re-enable the plugin so that the MCP servers restart with the new environment.